**Code review: the `ask` loop of a Claude inventory agent (Python SDK)**

The submitted function drives a `claude-opus-5-6` agent with adaptive thinking. `send()` wraps the Messages API request, `messages` is the shared history, and `RECORDS` is a dictionary of product and supplier data.

```python
def ask(question: str) -> None:
    messages.append({"role": "user", "content": question})
    response = send()
    messages.append({"role": "assistant", "content": response.content})
```

**Comment 1.** The function returns after one request. A response that calls a tool has no answer in it yet, so the user sees a lookup start and nothing more. Wrap the request in `while True` and leave only when `stop_reason` is something other than `"tool_use"`.

**Comment 2.** No results are returned. Build one `tool_result` for every `tool_use` block, link it through `tool_use_id`, and send the list in one user message. The SDK type for each item is `ToolResultBlockParam`.

**Comment 3.** Keep the assistant append as written. Filtering or reconstructing the content in a way that edits or rebuilds thinking blocks gets a 400 error from the Claude API.

Revised version:

```python
def ask(question: str) -> None:
    messages.append({"role": "user", "content": question})
    while True:
        response = send()
        messages.append({"role": "assistant", "content": response.content})
        if response.stop_reason != "tool_use":
            break
        results: list[ToolResultBlockParam] = [
            {
                "type": "tool_result",
                "tool_use_id": block.id,
                "content": RECORDS.get(str(block.input["id"]), "Not found"),
            }
            for block in response.content
            if block.type == "tool_use"
        ]
        messages.append({"role": "user", "content": results})
```

The final answer also lands in `messages`, since the append comes before the break.